The Elastic plugin for Claude includes two MCP servers. The first is called "Elastic" and connects to mcp.elastic.co. The second is called "Elastic Docs" and connects to www.elastic.co. Both are listed among the plugin's contents in the Claude plugin marketplace on claude.com, alongside skills and a telemetry mod for building with the Elastic stack.